# Handover: starting on the release bot

You are picking up a small Python project built on Claude Managed Agents, which is in beta under the header `managed-agents-2026-04-01`. The need is simple. Someone asks the release agent to deploy, remembers that the release note is due, and wants the draft now instead of after the deploy ends. Async tools cover this: the client runs the slow custom tool in the background and continues to message the agent in that same session.

Check your machine first.

- The SDK is at its latest version.
- The SDK can find a credential, for example your CLI sign-in.
- An agent environment exists.

Then create the agent. It uses `claude-opus-5-6` and has one custom tool, `deploy`, whose only input is a required string called `branch`:

```python
from anthropic import Anthropic

client = Anthropic()

deploy_tool = {
    "type": "custom",
    "name": "deploy",
    "description": "Deploy a Git branch to staging",
    "input_schema": {
        "type": "object",
        "properties": {"branch": {"type": "string", "description": "Branch name"}},
        "required": ["branch"],
    },
}

agent = client.beta.agents.create(
    name="Release Agent",
    model="claude-opus-5-6",
    tools=[deploy_tool],
)
print(agent.id)
```

Nothing in `deploy_tool` mentions background work, and nothing needs to. You turn async tools on when you create the session for this agent.

When the agent decides to deploy, the session's event stream delivers an `agent.custom_tool_use` event with the tool's `name`, the call's `id` and its `input`. Your client passes `id` and `input` to a background thread, which leaves it free to ask for the release note and to keep reading events. Starting the tool at once, with no check of the call's permission outcome, is suitable only while `deploy` is on `always_allow`.